**Claude already saw my tool definitions. Why send them twice?**

*I assumed that after the first call I could leave `tools` out of the body and just extend the conversation.*

Keep them in. In a Claude Messages API tool loop, the follow-up request repeats everything the first request contained and only then adds the new messages. That includes `tools`, the array of tool definitions, along with the same `model` and `max_tokens`. In Anthropic's weather example, both requests carry `"model": "claude-opus-5-6"`, `"max_tokens": 4096` and an identical `get_weather` definition. The part that differs is `messages`, which gains an `assistant` message with the first response's content and a `user` message with the tool's result. The repeated tool counts toward the billed input of the second request.